Anthropic-operated cloud platforms are run by Anthropic and billed through a marketplace. The platforms named in this group are Claude Platform on AWS, Claude Models on Google Cloud (Anthropic managed), and Claude in Microsoft Foundry. They stand apart from partner-operated platforms, on which the cloud provider invoices you. Amazon Bedrock belongs to that second group, so the two ways of reaching Claude on AWS fall into different billing categories.